Darryl Sladden, Staff Product Manager for AI at Box, explained in Anthropic's Box case study how he sees the division of work between Box and Anthropic. He said, "Box's strength is in how enterprise content is managed, governed, and put to work." He continued: "The intelligence to make a good slide is a different problem, and it's one Anthropic has already solved." Box used Anthropic's Skills API for document creation in the Box Agent.